**Allowing or ruling out a plain answer when tools are present**

Some applications on the Claude Messages API accept either a tool call or an ordinary reply. Others need some tool call every time and let Claude select the tool. The first case uses a `tool_choice` of `{"type": "auto"}`, and the second uses this value:

```json
{"type": "any"}
```

Only `auto` permits a reply with no tool call. Claude Opus 5 accepts `any`, while Claude Opus 5.5 and 5.6, Sonnet 5.5 and 5.6, Fable 5.1 and 5.2, and Mythos 5.1 and 5.2 answer it with a 400 error. On accepting models, `any` also errors with manual extended thinking (`thinking: {type: "enabled"}`).